Two services at a weather-alert startup need to reach Claude Managed Agents: an older one in Java and a newer one in Rust. The engineer assigned to both copied the dotted path `client.beta.agents` from a TypeScript snippet, and it matches neither codebase.

In the Anthropic Java SDK and the Anthropic Rust SDK, each step of the path is a method call, so both steps take parentheses:

```
client.beta().agents()
```

The `beta()` step reflects that Managed Agents support in the SDKs is beta. One expression therefore serves as the entry point to agents in both languages. What comes after it should be looked up per language. The Rust repository, `anthropic-sdk-rust`, lists its method signatures in `api.md`, and the Java repository, `anthropic-sdk-java`, holds the Java classes, builders and method signatures.